**The google-merchant-center-audit skill**

google-merchant-center-audit is a skill in the Google Merchant Center by Markifact plugin for Claude, and it runs a Google Merchant Center audit through Markifact. The audit reviews a whole Google Merchant Center account at once. Among the areas it covers are disapprovals, the quality of product data, and how prices compare against benchmarks.